**Adding a domain to a Claude Tag bundle**

*How do I add a domain to a Claude Tag bundle? TypeScript.*

Call `create` on the beta `bundles.domains` namespace of the Anthropic TypeScript SDK. The bundle's ID is the first argument and a params object is the second. In this snippet, `client` is your SDK client, `bundleID` identifies the bundle, and `params` holds the request parameters:

```ts
const domain = await client.beta.organization.claudeTag.bundles.domains.create(
  bundleID,
  { ...params },
);
```

The SDK sends POST /v1/organizations/claude_tag/bundles/{bundle_id}/domains. What comes back is typed `BetaClaudeTagBundleDomain`, which is also the return type of `retrieve` and `update` in the same namespace. This method is in beta, as both the `client.beta` prefix and the `Beta` in the type name indicate.